Getting a second attempt on a different model after Claude Fable 5.2 returns `stop_reason: "refusal"` can be arranged in three places. You can write the retry in your own code. You can use the SDK middleware. Or, if you call the model through the Claude API or Claude Models on Google Cloud (Anthropic managed), you can use server-side fallback, which is in beta on those two platforms.